**Which Okta field is behind a mismatched Claude email?**

If Claude received a plain username like `testuser1` during SCIM provisioning, the likely source is `user.login`, which Okta maps to SCIM `userName` by default and sometimes uses as the NameID. The email claim recommended for SAML and OIDC sign-on is `user.email`, so provisioning from one field and signing in with the other is a frequent cause of mismatches in Enterprise plans and Console organizations. When the value sent to Claude differs from the user's profile, check whether an app-level mapping overrides it; that override field is `appuser.email`.